A DevOps contractor inherits a tunnel whose CA certificate was registered before anyone used Terraform. She wants to manage that certificate as code without registering it again. The `anthropic_beta_tunnel_certificate` resource in the Anthropic Terraform provider supports import, for example with the `terraform import` command.

The import ID has two parts joined by a slash, `<tunnel_id>/<certificate_id>`. The tunnel ID has the form `tnl_...`, and the certificate's identifier is prefixed with `tcrt_`.

```shell
terraform import anthropic_beta_tunnel_certificate.example_beta_tunnel_certificate '<tunnel_id>/<certificate_id>'
```

In this command, `example_beta_tunnel_certificate` is the resource's name in her configuration, and she replaces both placeholders with the real IDs, tunnel first and certificate second.